Priya runs paid media for a furniture brand, and every campaign wrap-up costs her an afternoon. She reads exports, builds slides, writes a team update, and then fields requests for newer numbers. She wants one pass that covers all of it.

Claude Academy's "Recap your ad performance" use case describes this job as a marketing workflow in Claude Cowork that takes about 10 minutes. It produces a performance summary, a recommendation on what to improve, a recap deck, a digest posted to Slack, and a shared artifact that can be refreshed from the underlying data.

Priya optionally adds the Marketing plugin, connects her tools under Customize → Connectors, puts her exports in one working folder, and points Cowork at it. A single prompt then asks for the deck, the Slack digest with the top three movers, and the artifact.